**Getting the content of a tool-generated file from the Claude API**

When a tool such as the code execution tool has produced a file and an application needs what is inside it, the application sends a GET request with that file's ID to `/v1/files/{file_id}/content`. This Claude API method is named Download File. Files that did not come from a tool are outside its reach, since downloading is restricted to tool-generated files.